An operations director once forwarded a report containing a column that never existed and a confident explanation that the numbers didn't support. He asks the data team what rules their agent is given against this.

One set to compare with is the Data Integrity Requirements in Anthropic's warehouse skill skeleton, from the June 3, 2026 article "How Anthropic enables self-service data analytics with Claude." Under NEVER, it tells Claude not to make up data or columns, and not to make speculative assertions beyond what the data shows. Under ALWAYS, it requires safe division, flagged limitations and a clear line between observations and interpretations. The skeleton supplies wording for that line: an observation reads "data shows X," while an interpretation reads "this suggests Y." With those phrases, the director can tell a measured result from a reading of it.